**Priority of enterprise skills in Claude Code**

Enterprise skills, meaning skills that administrators deploy through Claude Code managed settings, take the highest priority. When a personal skill or a project skill has the same name as an enterprise skill, the enterprise skill overrides it. Enterprise deployment is therefore the right choice for mandatory standards, security requirements, compliance workflows, and coding practices that must be consistent across the organization.